Generating social copy and scheduling or publishing short clips to connected social accounts from a Claude chat is the area covered by these six tools:

```
opusclip_list_social_accounts
opusclip_create_social_copy_job
opusclip_get_social_copy_job
opusclip_create_post_task
opusclip_schedule_publish
opusclip_unschedule_publish
```

Together they form the social publishing group on the tool list of OpusClip, a plugin found in the Claude marketplace.